As a customer's OAuth access token nears its end, the Anthropic SDK reloads the sandbox credentials file and so can pick up a replacement written there. The window is 30 seconds in the Java SDK and 2 minutes in the others. Both windows count back from the file's `expires_at` value. This applies to tokens from Linked billing, the Claude Platform OAuth beta feature where each linked customer has a token that bills only that customer.